An engineer building a weather dashboard draws each picture himself as red, green and blue pixel values. He wants those pictures to appear as his camera in a Zoom meeting on Windows, and he would rather do the color arithmetic in his own code than call OpenCV.

For the Windows Meeting SDK, the Zoom plugin's send-raw-data guide (in the anthropics/knowledge-work-plugins repository) converts frames to YUV420 before sending, and it offers manual RGB-to-YUV formulas alongside the OpenCV call:

```cpp
// Y = 0.299*R + 0.587*G + 0.114*B
// U = -0.169*R - 0.331*G + 0.500*B + 128
// V = 0.500*R - 0.419*G - 0.081*B + 128
```

R, G and B are the red, green and blue inputs, and Y, U and V are the three outputs. Both U and V carry an added 128, while Y has no offset. Skipping the conversion and sending BGR data is what the guide blames for wrong colors.